Spend limits and rate limits are the two kinds of limits on the Claude API. A spend limit caps the cost an organization can run up on API usage in a month. A rate limit caps how many API requests an organization can send within a defined period of time. The first is measured in money per month, and the second in request volume over a time window.